The cold-start-interview skill of the employment-legal plugin (anthropics/claude-for-legal) sets a batch size for Claude's setup questions. Its rule, "Never ask more than 2-3 questions in one turn," means 2-3 answerable prompts with subparts counted, so one question with 5 subparts is 5 questions. The test the skill gives is whether the user can answer without scrolling; questions that do not fit on one screen are too many. It prefers structured tap-through questions where possible.